Every Monday, the founder of a landscaping-estimate app wants a list of which Claude API calls the contractors paid for and which the app covered. The developer hoped to rebuild it from archived responses, but they all look alike.

With Linked billing (beta, Claude API), a billed request that succeeds returns a normal response that doesn't say who paid. The app has to write its own log entry whenever it sends `bill_to: "user_profile"`, the value that charges the customer's Claude organization. In the Python SDK:

```python
import logging
import anthropic

client = anthropic.Anthropic()

logging.info("customer-billed request: profile=%s", "uprof_01HV9Z")
message = client.beta.messages.create(
    model="claude-opus-5-6",
    max_tokens=1024,
    messages=[{"role": "user", "content": "Estimate a 40 m hedge trim"}],
    betas=["user-profiles-billing-2026-10-01"],
    user_profile_id="uprof_01HV9Z",
    billing_policy={"type": "billing_policy", "bill_to": "user_profile"},
)
```

The beta header is required because the request sends `billing_policy`. The Monday report then comes from these log entries.